Students using a math tutoring app are used to watching a panel fill with a running recap of the model's reasoning while they wait. After the developer switches from Claude Opus 5.5 to Claude Opus 5.6, the panel stays empty and then fills late.

The recaps are thinking summaries, and on Claude Opus 5.6 each one arrives only after the reasoning ends. The same change meets code that comes from Claude Opus 5, 4.8, 4.7, 4.6, 4.5 or 4.1, or from Claude Sonnet 5.5 or 5. An interface that streams summaries has two options: show progress another way, or replace the summaries with thinking titles, which are in beta.

Timeouts need a look too. If the tutoring app calls Claude Opus 5.6 through LiteLLM, or through any client that waits for text, the developer should raise its timeout.